**Q: I'm new to background sessions in Claude Code. I tried `--resume` on one that's still running and got a message. How do I get back into it, and where are these commands listed?**

Use `claude attach` with the session's ID:

```
claude attach <id>
```

Claude Code 2.1.251 (August 28, 2026) changed the `--resume` message for a running background session so that it named this exact command. The same release added five commands to the output of `claude --help`: `attach`, `logs`, `stop`, `respawn`, and `rm`. On that version or later, running `claude --help` is the quickest way to find them.